About 3 hours of total study time, spread over 40 lessons, is what a life scientist should plan for when taking Claude Academy's structured program on AI-fluent scientific work. Anyone who expects a badge at the end should know that this program awards none. These figures describe the beta course AI Fluency for Scientists.